To pull a saved Motion video export with a fresh download link, or to see the status of an existing Motion job, a Claude user can add the Motion plugin from the Claude marketplace on claude.com. Browsing existing Motion chats and reading their messages are also covered. One limit applies: the listing says to "Create and edit videos only in the Motion app at https://motion.so." A request for a new video or an edit therefore belongs in that app, while looking up chats, messages, jobs and exports is what the Motion plugin handles.